**Worked example: a CA and server certificate for a manual MCP tunnel deployment**

When the Helm chart for MCP tunnels (research preview on Claude Platform) is installed without programmatic access, you produce the certificates yourself with `openssl` 1.1.1 or later. The tunnel's proxy accepts plain WebSocket connections, and an inner TLS session travels within that stream. The server certificate you make here serves that inner TLS, and its subject alternative name (SAN) has to include `*.<tunnel-domain>`.

First comes a self-signed CA valid for 3650 days:

```bash
export TUNNEL_DOMAIN=YOUR_TUNNEL_DOMAIN_HERE
mkdir -p mcp-tunnel/data
cd mcp-tunnel

openssl req -x509 -newkey rsa:2048 -nodes \
  -keyout data/ca.key -out data/ca.crt \
  -days 3650 -subj "/CN=mcp-tunnel-ca" \
  -addext "basicConstraints=critical,CA:TRUE" \
  -addext "keyUsage=critical,keyCertSign,cRLSign" \
  -addext "subjectKeyIdentifier=hash"
```

The three `-addext` options are spelled out so that the CA meets the tunnel certificate requirements whatever defaults a distribution ships in `openssl.cnf`.

Next, write an extension file and have the CA sign a 90-day server certificate:

```bash
cat > data/tls.ext <<EOF
subjectAltName = DNS:${TUNNEL_DOMAIN},DNS:*.${TUNNEL_DOMAIN}
authorityKeyIdentifier = keyid,issuer
extendedKeyUsage = serverAuth
EOF

openssl req -newkey rsa:2048 -nodes \
  -keyout data/tls.key -out /tmp/server.csr \
  -subj "/CN=${TUNNEL_DOMAIN}"
openssl x509 -req -in /tmp/server.csr \
  -CA data/ca.crt -CAkey data/ca.key -CAcreateserial \
  -out data/tls.crt -days 90 \
  -extfile data/tls.ext
```

Passing `-extfile` lets the commands run on OpenSSL 1.1.x, whereas `-copy_extensions` exists only from OpenSSL 3.0 onward.

Register `data/ca.crt` in the Claude Console. Put `data/ca.key` in durable, secure storage, because at renewal time you sign the replacement server certificate with it.